# How to apply the admin controls from Claude Code 2.1.347

Claude Code 2.1.347 (December 14, 2026) gave administrators several new controls. Two of them live in managed settings, the settings that an admin sets for an organization's users.

**1. Set up company sign-in through device management.** The release added sign-in through your company's identity provider. Set both of these in managed settings:

- `inferenceIdpOidc`
- `ANTHROPIC_BASE_URL`

People then sign in through the identity provider, and no `apiKeyHelper` script is needed.

**2. Decide whether to allow skills from MCP servers.** Skills supplied by MCP servers came to Bedrock, Vertex, Foundry and other clouds as a beta. An admin has to opt in by setting `disableDirectMcpSkills` to `false` in managed settings. Even then, these skills are not available in `claude -p`.

**3. Limit cloud environments, if you want to.** For Claude Code on the web, Team and Enterprise plans gained an Owner setting that turns off personal cloud environments. With it in effect, members can start new sessions only in environments shared with the organization.

**4. Tell users about the expiry warning.** An Enterprise Admin Console sign-in expires, and the release added a warning for the last 7 days before that happens. Users see it at startup, and `claude -p` writes it to stderr. The expiry also appears as a date in the output of this command:

```bash
claude auth status
```